"Are we actually getting faster?" asks the director of a bank's platform group, whose engineers ship features, handle routine tickets and are moving an old system to a modern platform. She wants evidence for each kind of work since agentic coding tools arrived.

Three indicators in Anthropic's guide "How to scale agentic coding across your engineering organization" fit her question. Sprint throughput lets teams correlate the timing of adoption with changes in feature delivery speed; the guide offers it for teams with established DevOps practices. Task completion time measures how long standard tasks take before and after implementation, a granular view that shows where agentic coding provides the most value. Migration velocity tracks the time required to modernize legacy systems, and it matters because faster migrations free engineering resources for other priorities.

She can apply throughput to features, completion time to routine tickets, and velocity to the migration.